A customer asks a camera-rental shop's Claude-powered assistant which battery fits a certain lens kit's body. The eval transcript shows several lookups and then a guess. The developer checks the reference notes she has been tuning and finds that batteries are never mentioned.

This is an artifact gap, one of five root-cause buckets that the `/claude-api hillclimb` workflow uses once tuning against a fixed eval has stalled. The artifact is whatever is being edited, here the notes, and the tell is a transcript in which the model guesses or searches because it never had the fact it needed. It is the only bucket for which the normal content loop should keep going, so adding battery details is the right move. The other four call for something else: fixing the grader, fixing the harness, reorganizing for structural failures, or, for variance, reporting best-so-far, raising reps or changing target.